# Two syncs and one value: setup.skip on Argo CD with your own CA

An Argo CD install of the Claude Enterprise MCP tunnel chart with the **Your own CA** option passes through two syncs. Under this option, the engineer creates a certificate authority (CA) for the tunnel and gives it to the chart's setup component in the `tunnel-ca` Secret. The chart value `setup.skip` changes between the syncs.

**Before the first sync.** Start with a new Application. Name it after the install and point its destination at the namespace of the same name. Borrowing the Application of a tunnel stack that is already running replaces that stack.

**First sync.** Values go under `helm.valuesObject` in the Application's `source` block. Values copied from an established install may set `setup.skip: true`, and for this sync the setting must be `false`:

```yaml
helm:
  valuesObject:
    setup:
      skip: false
    certificates:
      caSecret: tunnel-ca
```

**Second sync.** After the first sync, switch the value and sync again:

```yaml
helm:
  valuesObject:
    setup:
      skip: true
    certificates:
      caSecret: tunnel-ca
```

The second sync protects the running pods. If the value isn't set, later setup runs on Argo CD can give them a certificate that the tunnel doesn't trust. Continue with the rest of the deployment when the pods are Ready.

This sequence explains why copied values are a trap. The finished state of one such install is `setup.skip: true`, which is the wrong starting state for a new Application.

**Afterward.** Skipping setup doesn't make the `mcp-tunnel` Secret disposable. With your own CA, as with a setup token, that Secret holds the CA key that renews the server certificate, and it must not be deleted.